Developers at Kwame's design agency sign in to Claude Code with their Google work accounts, and they complain that the browser login comes back every time a session runs out. Kwame assumed sessions would renew in the background.

Claude apps gateway renews sessions silently with a refresh token, and by default it asks for one by requesting the `offline_access` scope. Google ignores that scope. With Google Workspace as the identity provider, meaning `oidc.issuer` is `https://accounts.google.com`, Kwame has to request offline access another way. He sets two options in `gateway.yaml`:

- `oidc.scopes: [openid, profile, email]`
- `oidc.extra_auth_params: { access_type: offline, prompt: consent }`

The first leaves `offline_access` out of the scope list, and the second sends Google the extra authorization parameters. With both set, the gateway gets refresh tokens from Google and can renew a developer's session without another browser login.